# Reference card: definitions, dispatcher and loop for a multi-tool Claude agent

A hand-written agent on the Claude API has three parts. The snippets use the Anthropic Python SDK.

**1. Definitions.** A new capability is another entry with `name`, `description` and `input_schema` in the existing `tools` array. Assuming `tools` already holds a `create_calendar_event` definition, this addition lets Claude check a day's schedule before creating an event:

```python
tools.append({
    "name": "list_calendar_events",
    "description": "List all calendar events on a given date.",
    "input_schema": {
        "type": "object",
        "properties": {"date": {"type": "string", "format": "date"}},
        "required": ["date"],
    },
})
```

**2. Dispatcher.** One function maps the `name` on a `tool_use` block (Claude's request to run a tool) to your implementation and reads arguments from the block's `input`. An unrecognized name produces an error dictionary. The return values here are hardcoded stand-ins for a calendar API.

```python
def run_tool(name, tool_input):
    if name == "create_calendar_event":
        return {"event_id": "evt_123", "status": "created", "title": tool_input["title"]}
    if name == "list_calendar_events":
        return {"events": [{"title": "Existing meeting", "start": "14:00", "end": "15:00"}]}
    return {"error": f"Unknown tool: {name}"}
```

**3. Loop.** A response from `claude-opus-5-6` might contain several `tool_use` blocks when the calls are independent, so the loop walks all of `response.content` and does not stop at the first match. It begins after an initial `client.messages.create` call has set `response`, and `messages` is the conversation history.

```python
while response.stop_reason == "tool_use":
    tool_results = []
    for block in response.content:
        if block.type == "tool_use":
            tool_results.append({
                "type": "tool_result",
                "tool_use_id": block.id,
                "content": json.dumps(run_tool(block.name, block.input)),
            })
    messages.append({"role": "assistant", "content": response.content})
    messages.append({"role": "user", "content": tool_results})
    response = client.messages.create(
        model="claude-opus-5-6", max_tokens=1024, tools=tools, messages=messages
    )
```